When an MCP-app widget, the in-chat UI that an MCP server shows inside a sandboxed iframe, appears as an empty rectangle and no error is visible, the remedy is to put the `ext-apps/app-with-deps` bundle directly into the widget HTML. The failure comes from esm.sh trying to fetch transitive `@modelcontextprotocol/sdk` dependencies, which the iframe's Content Security Policy blocks through its `script-src` directive. Both the diagnosis and the fix appear in the problem-to-fix table of the `build-mcp-app` skill's iframe-sandbox reference, in Anthropic's mcp-server-dev plugin.